Writing "monitor students" in a plan is not enough to gauge readiness under the ELA (English language arts) rules of Anthropic's `k12-lesson-differentiation` skill. Those rules call for a specific prompt, placed mid-lesson or at the lesson's end, and a tiered exit ticket is accepted as one. The prompt goes in two places, the teacher plan and the per-level student materials. Rule R5 calls this required element the formative check.